**I get `trigger` and `keep`, those make sense. But my teammate's config for clearing tool results has a third thing, `clear_at_least`, and I honestly can't tell why we'd need it.**

It's there because of prompt caching. In the Claude API, the beta `clear_tool_uses_20250919` edit (sent with `context-management-2025-06-27`) invalidates cached prompt prefixes whenever it fires, and you incur cache write costs afterward. `clear_at_least` ensures a minimum number of tokens is cleared each time, so the invalidation is worthwhile. In Python:

```python
{
    "type": "clear_tool_uses_20250919",
    "trigger": {"type": "input_tokens", "value": 30_000},
    "keep": {"type": "tool_uses", "value": 4},
    "clear_at_least": {"type": "input_tokens", "value": 10_000},
}
```

Here every firing clears at least 10,000 input tokens. Later requests can then reuse the newly cached prefix.